Diego runs live sales workshops through a Zoom meeting embedded in his company's site. He wants an extra button in the meeting toolbar and a green outline around whoever is talking. Zoom Meeting SDK Web Component View handles both in the `customize` object of `client.init()`. Buttons go in the `toolbar.buttons` array, each with `text`, a `className` and an `onClick` handler. The active speaker indicator takes its color from `strokeColor`, under a key that the Component View skill in the Zoom plugin for Claude spells `activeSpaker`, without the first "e" of "Speaker".

```javascript
customize: {
  toolbar: {
    buttons: [
      {
        text: 'Custom Button',
        className: 'custom-btn',
        onClick: () => { console.log('Custom button clicked'); }
      }
    ]
  },
  activeSpaker: { strokeColor: '#00FF00' }
}
```